**Q: Does the Claude API cost breakdown only give me the top spenders? And what counts as a row?**

You get everything, not a capped top set. The beta endpoint `GET /v1/organizations/analytics/cost` (Get Cost By Dimension) returns one row for each combination of your `group_by[]` dimensions that has cost in the date range. When `time_bucket_width` is set, you get one row per combination per time bucket. Rows are ranked by spend or ordered by time bucket, and every combination is returned across pages, so keep paginating to collect them all.

For example, grouping by `model` and `product` gives a row for each model and product pair with cost. If you send neither `group_by[]` nor `time_bucket_width`, a single row aggregates the whole range.